When someone is watching a screen for a reply from the Claude API, having to wait for the last piece of output before reading any of it makes the whole generation time visible as a wait. Letting that person begin with the first visible output shortens how long the wait feels, more than how long the response really takes. The setting that does this is streaming, applied to the requests whose output a user reads.